Examples in the anthropic-sdk-rust repository, home of the Anthropic SDK for Rust, are meant to be few and short, with about one for each helper. According to its CLAUDE.md, an example opens with one `//!` sentence and the command that runs it, and it has an entry in `Cargo.toml`. A related rule covers cargo features: each new one gets a row in `src/lib.md`.